**Q: Claude for Education is asking me for a Client ID to connect Canvas. Is that something Anthropic sends us?**

The Client ID comes from Canvas itself. Canvas LMS generates it when an administrator saves the Claude LTI Developer Key, and you can find it in Canvas under **Admin -> Developer Keys**. Copy it from there into the Client ID field of the settings modal that opens when you enable Canvas under Organization settings > Connectors in Claude for Education. It is the same Client ID used earlier to install the Claude LTI as an app "By Client ID." The modal also requires the Canvas Domain and a Deployment ID.